**Planning client code for a two-model Claude workflow**

Client code that involves two models might be expected to collect one model's output, forward it to the second and send the answer back. None of that is needed when the consultation runs on Anthropic's servers inside the original `/v1/messages` request: the app normally sends once and receives once. What the client should still handle is a turn that pauses mid-call, which it resumes with another request. Claude's advisor tool, in beta, behaves this way when an executor model consults its advisor model.